Kwame hosts his company's plugin catalog on an HTTPS server that rejects any request lacking both a token and a tenant header. He tried reusing the script that supplies inference credentials, and it didn't work.

In Claude Desktop on 3P, that catalog is a `url` plugin marketplace, and its credential helper (the executable at `credentialHelper`, used when `credentialKind` is `"credentialHelper"`) can print a flat JSON object of HTTP headers to stdout:

```json
{"Authorization": "Bearer …", "X-Tenant": "acme"}
```

Claude Desktop sends every header in the object on each request to that marketplace, so both of the server's requirements are met. This output form is for `url` sources only. Kwame's first attempt failed because an inference credential helper prints a `{"token": …}` object, which doesn't work as marketplace credential helper output.